**Is the Claude Fable 5.1 system card basically the spec sheet, with context size and token prices?**

No, it serves a different purpose. The system card is about safety evaluations and deployment decisions, and it addresses those subjects for two models, Claude Fable 5.1 and Claude Mythos 5.1. You can read it at https://www.anthropic.com/claude-fable-5-1-mythos-5-1-system-card.

The numbers you're after are on the Claude Fable 5.1 overview page in the Claude Platform docs: a 1M-token context window, 128K tokens of maximum output, $10 per million input tokens and $50 per million output tokens. Open the overview when you need specifications, and open the system card when you want to know how these two models were evaluated for safety and what was decided about deploying them.